**This confused me: I never added our service account to the default workspace, yet when I queried its membership there through the Claude API I got a record back with `implicit: true`. What am I looking at?**

That is how Get Service Account Workspace Member (`GET /v1/organizations/workspaces/{workspace_id}/service_accounts/{service_account_id}`) treats the default workspace. When a service account has no explicit membership in the default workspace, the endpoint returns its implicit membership, marked `implicit: true`. If the service account has been explicitly added to the default workspace, you get that explicit membership instead, with the role that was assigned to it. The request needs an `org:admin`-scoped OAuth access token, because the endpoint does not take Admin API keys.